Jamal just joined a shipping company, and the cloud team handed him a long string beginning with `arn:aws:bedrock:`, telling him to send his Claude Code traffic through it. At his last job he only ever typed a short model name, so he isn't sure where this one goes.

The string is an application inference profile ARN, and it goes in the same place as the short form. For Claude Code on Amazon Bedrock, the `ANTHROPIC_MODEL` environment variable accepts either kind of value. An inference profile ID looks like this:

```bash
export ANTHROPIC_MODEL='us.anthropic.claude-sonnet-4-6'
```

An application inference profile ARN looks like this:

```bash
export ANTHROPIC_MODEL='arn:aws:bedrock:us-east-2:your-account-id:application-inference-profile/your-model-id'
```

Jamal pastes in the ARN he was given. `ANTHROPIC_MODEL` selects the primary model, so background tasks such as session title generation will use it as well.